**I read that the EFS bucket policy blocks roles by name. What exactly is the rule, and which roles get through?**

The bucket policy in the Enterprise Frontier Safeguards (EFS) CloudFormation stack refuses every IAM role whose name begins with `anthropic-efs-`. A role with that prefix is exempt only when three things are all true: it is in the same AWS account as the stack, it has no path, and its name starts with `anthropic-efs-<RoleDigest value>-`. `RoleDigest` is the 20-character parameter that makes the stack's role names its own.

For your own roles the guidance is simple. Any role that needs the bucket, including the one that deploys the template, should have `anthropic-efs-` in neither its name nor its path.